**Rolling the Claude Code CLI out onto a gateway**

An organization that runs a Claude apps gateway for sign-in and inference routing needs every developer's Claude Code CLI to use it. The rollout happens device by device: the administrator distributes one settings file to each machine, usually with an MDM platform, and that file is `managed-settings.json`. Its login keys send `/login` to the gateway. One caveat applies to fleets managed with Windows Group Policy or macOS configuration profiles: there, most of the file's keys are ignored by default and must be repeated in the policy or profile.